Shutting down the previous release is the first of two commands that switch stacks in a Docker Compose upgrade of self-hosted Claude Managed Agents. You issue it while standing in the old Compose directory, and it confirms that the new `.env` is present before stopping anything. Supply the full path to the `compose` directory of the new archive, and don't include `-v`, which would delete your database. The command chains `ls` and `docker compose down`:

```bash
ls "<new-directory>/.env" && docker compose down
```